**A colleague has Claude Code features that I don't. Where can I see whether my setup is switching things off?**

Run `/status`. Claude Code 2.1.326, dated November 16, 2026, added a row there that says when features are turned off by your provider or by an environment variable such as `DISABLE_TELEMETRY`. That covers two sources of difference between machines: the provider you connect through, and variables set in your environment. `DISABLE_TELEMETRY` is one example of such a variable, and the row is not limited to it. If `/status` shows nothing of the kind, also compare `claude --version` output with your colleague's.